**I've never used QuickBooks at all. I assume I have to go set up my company on Intuit's side first before the Claude plugin is any use to me?**

That assumption is mistaken, going by the marketplace listing for the Intuit QuickBooks plugin for Claude. The listing addresses newcomers directly: "New to QuickBooks? Create your company right in Claude and connect your bank to get started." So someone with no existing QuickBooks company can create one from within Claude and then link a bank. After that, the plugin is meant for QuickBooks Online bookkeeping in Claude, the same as for people who already had a company.